**First thing to send on a new SSE stream under MCP's SEP-1699?**

Send an event made of an `id` and an empty `data` string, and send it immediately. SEP-1699, the Model Context Protocol (MCP) proposal created on 2025-10-22 for the Streamable HTTP transport, makes this a MUST for any server that starts a server-sent events (SSE) stream.

The event carries no content. Its job is to prime the client: the client now holds an event ID, and if the connection ends it can reconnect with that ID as the `Last-Event-ID`. Having sent an event ID is also the condition under which SEP-1699 lets the server disconnect. Since the proposal records the design as accepted, confirm the requirement in the current MCP specification.